**Q: If I set `allowManagedMcpServersOnly` and leave `allowedMcpServers` empty, does that switch off every tool and connector in Cowork?**

No, its reach is narrower than that. In Cowork (local mode) in Claude Desktop, this pair of Claude Code managed settings blocks the MCP (Model Context Protocol) servers that plugins provide. The key doesn't apply to connectors, and it doesn't apply to Cowork's built-in tools, so it leaves both untouched.

For the block to take hold in Cowork, the keys must be on the computer, in `managed-settings.json` or in a Claude Code policy from your device management tool, because Cowork tasks never receive server-managed settings. The keys also stop applying to Cowork when the Claude Desktop policy sets `requireCoworkFullVmSandbox` to `true`.